The Playbook in the commercial-legal practice profile, the team document written by the cold-start interview in Anthropic's claude-for-legal repository, is divided into two sides. Sales-side means the company sells its products or services, is the vendor, and usually works on its own paper. Purchasing-side means the company buys from third-party vendors or suppliers, is the customer, and usually works on the counterparty's paper. An "Active side" field is set to sales, purchasing or both. The profile explains the split by saying: "The answer changes every playbook position."